Exporting a Claude Docs document through the Compliance API yields its current text as Word files, with each text-bearing tab becoming a .docx inside a ZIP archive. Edit history, comments, and uploaded files are not part of the export. Claude Enterprise organizations request this beta download by adding the query parameter `multi_file_format=zip` to the code artifact content path:

```
GET /v1/compliance/apps/code/artifacts/{artifact_id}/content?multi_file_format=zip
```